The `/theme` command in Claude Code shows themes from three places. It lists the built-in presets, any custom themes you have defined yourself, and any themes contributed by plugins you have installed. Custom themes are JSON files kept in `~/.claude/themes/`. At the end of the list is a **New custom theme…** entry for creating another one interactively.